**Four numbers in `region`: width and height, or corners?**

*Implementing zoom. Got `[100, 200, 400, 350]`. Is that x, y, w, h?*

They are corners. The `zoom` member of the `computer_toolset_20260801` toolset inspects part of the screen at full resolution, and `region` is `[x0, y0, x1, y1]`, the top-left point followed by the bottom-right point. The full call looks like this:

```json
{
  "type": "tool_use",
  "id": "toolu_01Kf7k2WpB4zQx6sC9dR3hTf",
  "name": "zoom",
  "toolset_name": "computer",
  "input": { "region": [100, 200, 400, 350] }
}
```

Here the area spans from (100, 200) to (400, 350) in the pixel space of your full screenshots. Capture only that area and return it as an image, scaled to fit within your usual screenshot dimensions with its aspect ratio preserved.